**Our plugin just got listed in Anthropic's directory. Where do I actually see whether anyone uses it?**

Look in the developer portal, the same portal whose steps you follow to submit a listing. Usage figures for anything listed in Anthropic's directory at claude.ai/directory, the catalog inside Claude where people find and add plugins and connectors, are in that portal. This holds for both kinds of listing: a plugin (the package people add once and use across Claude) and a connector (an MCP server that gives Claude access to your product or data). A plugin you distribute yourself or only inside your organization is different: its figures are in Claude Code or on the plugin's page in claude.ai.